**Q: Our security engineer manages everything with IAM in our cloud account. Does that extend to Claude, or is there a separate user list to maintain?**

When you use Claude on a cloud platform, your cloud account's access controls determine who can use it, and identity and access management (IAM) is one example of those controls. Your engineer grants or removes access to Claude there.

That differs from Claude's own organization types. A Claude Console organization (for building with the Claude API) and a Claude Enterprise organization (for Claude apps such as claude.ai) each have members with organization roles. For the specifics of a given cloud, consult the Claude page for that platform.